**Q: The access restriction lives under "Channels" in the admin menu, so I figure I need a separate setting to cover direct messages to Claude?**

No second setting is needed for that. The Claude Tag access toggle applies to Slack channels and DMs alike, even though you reach it through **Claude's access > Channels > Slack** (the **Advanced** tab, under **Access**).

On Enterprise the toggle is **Restrict to roles with Claude Tag access**; on Team it is **Restrict to your organization**. Whichever one your plan shows, the requirement it sets governs a DM to Claude just as it governs a request in a channel. The exception to remember is on the Team plan, where the toggle doesn't always require sign-in in Slack Connect channels.